**Legacy (disabled)** is how the **Claude Tag version** setting shows the earlier Claude in Slack app, which is retired. In a Slack workspace paired with a Claude organization, mentioning `@Claude` in a channel still on this value gets a notice or no reply. To fix it, open the channel's page under **Claude's access > Channels** and set **Claude Tag version** to **New** on its **Advanced** tab. If the channel inherits the setting, make the change on the **Advanced** tab of its workspace's page instead.